**Q: My prep course's subject list doesn't match the NCBE outline. I figured the course knows best, so I should follow it. Would the law-student plugin agree?**

It would not. The `bar-prep-questions` skill in Anthropic's claude-for-legal law-student plugin advises that when a prep course and the NCBE outline disagree, the student should go with the NCBE outline and tell the prep course. The NCBE is the body that developed the NextGen Bar Exam. The skill calls verifying your jurisdiction's exam format and subject list against the NCBE's current outline before studying "the single most important thing you can get right". Its reason is that studying the wrong subject list is the one mistake the skill cannot undo for the student.